A logistics startup has always reached Claude through Amazon Bedrock alone and has never signed up with Anthropic directly. Now it wants to offer shippers an arrangement where their requests aren't stored, and the setup steps say to sign in to an organization that the startup doesn't have.

This can happen: a company that uses Claude only through Amazon Bedrock might have no Anthropic organization. Offering zero data retention (ZDR) to end customers on Amazon Bedrock needs one, and creating it comes before requesting access in AWS. The company's admin opens the Verification Portal at https://portal.anthropic.com, creates a free account, and selects **Company or organization**.

The new organization has a further job afterward. It is where the startup creates its user profiles, whose IDs are sent on requests for the end customers it offers ZDR to.